After every Monday meeting, the manager of a veterinary practice has a page of scribbles full of "someone should" items that never reach anyone's list. The practice's written procedures also drift out of date as routines change.

MeisterTask's listing in the Claude marketplace describes a fix through the MeisterTask MCP server, the connector between a MeisterTask workspace and an AI assistant. According to the listing, once authorized, the assistant can capture meeting notes as MeisterTask Notes, automatically turning action items into assigned tasks. An item such as reordering exam gloves becomes a task with a person attached. The listing also says the assistant can read and edit Notes to keep a team's documentation up to date as work progresses, so the manager can ask it to revise the written procedure when the meeting changes how something is done.